**Onboarding questions: credentials and roles for Claude Models on Google Cloud (Anthropic managed)**

This platform is the Anthropic-operated Claude API reached through a Google Cloud project. Its SDK clients, such as `AnthropicGoogleCloud` in Python and TypeScript, are in beta.

*Who issues my API key?* Nobody does. The platform has no API keys, and the Claude Console cannot create any for this organization. If `ANTHROPIC_API_KEY`, `ANTHROPIC_AUTH_TOKEN` or `ANTHROPIC_BASE_URL` is set in your shell, the SDK clients pay no attention to it.

*Then what does the client send?* It sends a Google access token that it obtains from Application Default Credentials. On a laptop, sign in once:

```bash
gcloud auth application-default login
```

Code running on Google Cloud uses its attached service account, and a key file is supplied through `GOOGLE_APPLICATION_CREDENTIALS`. Service account impersonation and Google's Workload Identity Federation go through the same mechanism.

*Is signing in enough?* No. Whichever identity makes the calls must hold the IAM role `roles/claude.user` on the project.

*My first call returned 403. Where do I look?* Begin on the Google side, since Google can be the one refusing. Confirm that `claude.googleapis.com` is enabled on the project and that your identity has `roles/claude.user` or `roles/claude.admin`. Organization-level routes, whose paths start with `/v1/organizations/`, require `roles/claude.admin`.

*Why can't I open the Claude Console?* Among the predefined roles, `roles/claude.admin` is the only one that opens it, and the way in is through the Google Cloud console. A developer without Console access asks someone who has it for the workspace ID, which starts with `wrkspc_`.

*Can I script administration instead?* Only in part, because most of the Admin API is not offered on this platform.